# How to match `sha256:` references to their text in Python

In some organizations, a `tool_use` block in a Compliance API remote session transcript (Claude Enterprise only) shows `sha256:<hash>:<path>` in its `input` where a long text argument would be. Claude sent that text to a connector through a file. These steps recover and confirm it.

1. **Fetch with room to spare.** File entries are cut at 10,000 bytes by default, so request the messages with `tool_result_max_bytes=-1`. The equivalent for chat messages is `tool_result_max_chars`, whose default is 10,000 characters.
2. **Read references from whole inputs.** A block shortened by a byte cap has `"truncated": true`, and a shortened `tool_use` input will not parse as JSON. Raise `tool_use_input_max_bytes` and refetch those.
3. **Find the entry.** The `tool_result` ends with one `text` entry for each reference, opening with the line `[Text from file sha256:<hash>:<path>]`.
4. **Hash the body.** A tool can produce lookalike text, so hash what follows the first line of an untruncated entry and compare it with the hash in `input`.

```python
import hashlib

def hash_entry_body(entry_text: str):
    _first_line, _, body = entry_text.partition("\n")
    return hashlib.sha256(body.encode("utf-8"))
```

5. **Allow for unmatched references.** No entry may exist if the call was denied, the user stopped Claude mid-call, the text was edited before it was sent, or the session used a self-hosted runner pool. Uploads and attachments use this kind of reference and never get an entry.

Entries that open with `[Text from file <path>]` hold a saved connector result and offer no hash to check.